**Numbers in the listings, and what each one counts**

Several entries in Anthropic's "Powered by Claude" directory, a curated list of businesses that use Claude, include a figure. Each figure is a claim made in that company's listing, and each has a specific unit and qualifier.

1. **Over 6 million educators.** This is MagicSchool's stated usage. MagicSchool is an AI platform built for K–12 schooling and tagged Education, with curriculum-aligned tools, district-level safety and AI literacy for students. The number counts educators.
2. **Over 400 IP teams across 6 continents.** Solve Intelligence, tagged Communications, says this many intellectual property teams use its AI patent software for patent application drafting, prosecution, claim charts and invention harvesting. The unit is teams.
3. **Three clicks.** Rork, under Coding tools, lets users build a real mobile app using plain English, and its listing says publishing to the App Store takes three clicks.
4. **Up to 60%.** Semgrep's listing says the Autotriage feature of Semgrep Assistant reduces backlogs by up to this amount by eliminating false positives. The words "up to" mark a ceiling.

Other entries in the same categories describe capabilities without numbers. Under Education, Notability offers a note-taking toolkit with study features, and StudyFetch helps students create flashcards, quizzes and interactive study materials from course content. Under Coding tools, Lovable offers AI-powered development with code generation and automated workflows, and Replit lets anyone, technical or not, build and deploy full-stack apps from a browser without installation, setup or configuration.